**I set `crossSessionInbound` to `refuse` in my user settings, yet one session still gets messages from other Claude Code sessions. Where should the setting live so it sticks?**

Location matters. `refuse` tells Claude Code to discard the incoming cross-session messages that the `crossSessionInbound` setting covers:

```json
{
  "crossSessionInbound": "refuse"
}
```

When that value sits in your user settings or in the project's `.claude/settings.json`, the `--settings` flag and other settings sources can override it, so check whether your session was launched with one that sets a different value. A `refuse` placed in `.claude/settings.local.json` is different: it applies over every other source. Move the value there when you need the session to discard those messages regardless of what other sources say.